**How many compartment IDs does Claude Enterprise have?**

One. Workspaces in the Claude Console are looked up individually to get the compartment IDs for an AWS KMS key policy, but a Claude Enterprise organization has a single ID to copy. Its location is claude.ai: go to **Organization settings**, open the Data and privacy page at https://claude.ai/admin-settings/data-privacy-controls, and take the value from the organization's key in the **Encryption keys** section.